**I assumed Auto mode was opt-in. Do we need to do anything if we don't want it in Code?**

You do, because it isn't opt-in. In Claude Desktop on 3P, where the desktop app uses your own third-party cloud provider for inference, new Code sessions normally start in the Auto permission mode. Code keeps offering that mode unless an admin sets `autoModeEnabled` to `false`.

Set the value before the first user signs in. Deliver it from the Enterprise Admin Console, an MDM profile, or a bootstrap server, since users can edit the local configuration file. The console can't enforce settings alone, so with it you also deploy `forceLoginOrgUUID` in a machine-level managed profile.